`Send`, reached through `client.Beta.Sessions.Events` in the Anthropic Go SDK, delivers a user message to a Claude Managed Agents (beta) session. A complete call passes the context, the session ID and a params struct with one event, and the returned error is checked right afterward:

```go
_, err = client.Beta.Sessions.Events.Send(ctx, session.ID, anthropic.BetaSessionEventSendParams{
    Events: []anthropic.BetaManagedAgentsEventParamsUnion{{
        OfUserMessage: &anthropic.BetaManagedAgentsUserMessageEventParams{
            Content: []anthropic.BetaManagedAgentsUserMessageEventParamsContentUnion{{
                OfText: &anthropic.BetaManagedAgentsTextBlockParam{
                    Text: "Review the auth module",
                },
            }},
        },
    }},
})
if err != nil {
    panic(err)
}
```

If the reply will be streamed, the session's event stream must already be open, because it delivers only later events.